Loss of objectivity is one of the Idea stage challenges in Anthropic's Founder's Playbook, which puts it this way: "Confirmation bias now comes with a research engine." The playbook says that AI follows the founder's direction. Asked to validate an idea, it will find supporting evidence, and asked to size a market, it will find the number that makes the TAM (total addressable market) look fundable. A founder can thus construct a well-researched-looking case for a bad idea while feeling confident that this is due diligence.